# Questions and Answers on Maintaining Claude Code Slash Commands

Slash commands are Markdown prompt files that Claude executes in Claude Code. The answers below follow the command-development skill of the plugin-dev plugin in Anthropic's anthropics/claude-plugins-official repository.

**When does a command folder need subdirectories?**
The skill suggests them at 15+ commands that fall into clear categories. A set of 5-15 commands without clear categories can stay flat, with files such as `build.md`, `test.md` and `deploy.md` placed directly in `.claude/commands/`. That directory is described as a legacy format, with `.claude/skills/<name>/SKILL.md` preferred for new skills.

**Does moving a file into a subdirectory rename the command?**
It does not. A file at `.claude/commands/git/commit.md` is still `/commit`, and the folder appears as a namespace in `/help`, giving `/commit (project:git)`. In the same way, `.claude/commands/ci/build.md` is `/build (project:ci)`. The grouping makes related commands easier to find.

**How can a command be restricted to manual use?**
Set a boolean field in the YAML frontmatter, the configuration block at the top of the file:

```yaml
---
disable-model-invocation: true
---
```

The field prevents the SlashCommand tool from calling the command programmatically. Its default is false.

**Must a command take arguments in order to work on files?**
No. The `@` syntax, which includes a file's contents, can point at known files statically, as in `Review @package.json and @tsconfig.json for consistency`.

**Can one prompt refer to more than one file?**
Yes. The skill's example is `Compare @src/old-version.js with @src/new-version.js`, which goes on to ask for breaking changes, new features and bug fixes.